# Questions after upgrading Claude Code from v2.1.210 to v2.1.216

These answers concern background sessions and agent view, the research-preview screen that `claude agents` opens to list them.

**Why has the process stopped for a conversation I backgrounded and left alone?**
That change arrived in v2.1.214. A session sent to the background with `←` or `/background` and idle with nothing running began having its process stopped like other idle sessions. Previously it held its process and the background service open indefinitely.

**Will a gateway-authenticated session still say `Not logged in` when I wake it?**
v2.1.211 addressed that for sessions using a gateway `ANTHROPIC_AUTH_TOKEN`. Attaching or replying from the directory the session runs in forwarded the shell's gateway `ANTHROPIC_BASE_URL` again, under the conditions that apply to a fresh dispatch.

**Can I authenticate an MCP server from a background session?**
Yes, with a terminal attached. v2.1.213 let MCP authentication actions, the `/mcp` settings list and `/install-github-app` run while attached, and refused them only when nobody was, with a message to attach and run the command again. v2.1.208 through v2.1.212 refused them even when attached.

**Where did the permission mode in the `/fork` confirmation go?**
v2.1.216 dropped it when the multi-line confirmation became a single line: the copy's state, its row name and its session ID for `claude attach`. The endings `runs in the origin tree` and `edits this checkout` appeared only when the copy runs in the main working tree or edits your open checkout. The name became clickable, backgrounding the current session and opening agent view in the copy's.

**Does a failed stop still block `Ctrl+X`?**
It did until v2.1.216, when pressing `Ctrl+X` twice began deleting the session anyway. Deleted sessions with a dead worker process also stopped reappearing on refresh.